**Same gray border on the light and dark Claude buttons, right? I only copied one value.**

Not quite: there are two grays. The 1-pixel solid border is `#87867F` on the light button and `#73726C` on the dark button. The color that both versions share is the logo's, `#D97757`, which the button CSS sets on the SVG path:

```css
.claude-button path {
  fill: #D97757;
  stroke: none;
}
```

The border comes from `border: 1px solid var(--claude-button-border)`, so adding the `claude-button-dark` class beside `claude-button` switches it to the right gray. These colors are fixed for the sign-in and Linked billing buttons of Claude Platform OAuth, which is a prerelease Beta Service that can change and might not be suitable for production.